A developer building a bedtime-story app in Rust sends a prompt to Claude with `create()`, and the child stares at a blank screen until the whole story comes back. She wants the words to arrive piece by piece instead. The Claude API Rust SDK offers streaming for this: the response is delivered as a series of events rather than as one finished reply. The streaming counterpart of `create()` is `create_stream`, called on `client.messages()` with the request parameters:

```rust
let mut stream = client.messages().create_stream(params).accumulate().await?;
```

Here `params` holds the request, and `client.messages().create_stream(params)` starts the stream. The `accumulate()` call is an addition that makes the stream also build the final message. Once the `.await?` resolves, the app reads events from `stream` and can show story text as it comes.